**We built a data-migration tool that runs for roughly five minutes, and our users stare at a silent agent the whole time. Does the Claude API have a fix, and what's the catch?**

Async tools cover this case: custom tools that take minutes. Your application replies to the slow call immediately and delivers the tool's result once it's ready, so the agent doesn't have to fall silent on every call.

Check these conditions first. The model you call has to support async tools. You need a tool loop that you wrote yourself. Requests sent through an SDK or the CLI should use the latest version. The catch is compatibility: some features have limits with async tools or aren't available with them, so review the other features that your agent depends on.